`claude_desktop_config.json` and extensions are two places a person's own MCP server can come from, and Claude Desktop v6.28899.2 (2026-11-19) changed how name clashes with them were settled in third-party (3P) deployments. When such a server had the same or a similar name as the organization's, the organization's server was used in Chat, Cowork and Code. The person's server stayed off, and the app said why. Renaming it there brought it back.